The network probe that `initialize()` runs in Anthropic Sandbox Runtime (srt) on Windows includes two kinds of connect that the network fence does not cover: one while impersonating the anonymous token and one under a deny-only copy of its token. These are reported, not refused. With loopback open (an install made with `--allow-loopback`), the connects that must be blocked go to the one loopback port that stays blocked, and one more connect, to a loopback listener the library binds for the probe, must succeed.